Managed Agents and the Messages API are the two routes shown for reaching an MCP server once it sits behind an Anthropic MCP tunnel. Those instructions come at the very end of setup, after the container stack has been started and the logs of both the proxy and the tunnel have been checked. The command that does this is `/create-docker-mcp-tunnel`, part of the mcp-tunnels plugin.